**Questions and Answers on Anthropic's Webinar for Physician-Builders**

*Why does Anthropic pair a coding tool with medicine?*
On its page for the webinar "Claude Code for Healthcare: How Physicians Build with AI," Anthropic states that the capabilities behind Claude Code's effectiveness in software development also map well to two other kinds of work: clinical workflows and scientific workflows.

*Does a cardiologist take part?*
Yes. Michał Nedoszytko, MD, PhD, is a cardiologist at Cliniques de l'Europe. The webinar features him as a physician who builds clinical applications with Claude Code, and his speaker listing identifies him as a Claude Code Hackathon winner.

*Are the examples limited to clinical problems?*
No. The webinar's live demos show solutions that physicians built with Claude Code, and Anthropic describes the problems that they address as clinical and administrative.

*What does the webinar say it covers on safety?*
The learning agenda includes a discussion of safety and verification in clinical contexts. Viewers learn how physicians who build with Claude Code are approaching three concerns, which Anthropic lists as "auditability, compliance, and output traceability."

*What are viewers expected to take away?*
Anthropic's description promises insights and concrete examples of how to get started building.